# Decision guide: `TodoWrite` or the Task tools in the TypeScript Agent SDK

An agent built on the TypeScript Agent SDK (`@anthropic-ai/claude-agent-sdk`) can track progress in one of two ways. Three questions tell you which one a session gets.

**1. Which model runs the session?** `TodoWrite`, `TaskCreate`, `TaskGet`, `TaskUpdate` and `TaskList` are on by default only for Claude Opus 4.7, Claude Sonnet 4.6, Claude Haiku 4.5 and earlier models. Any other model needs an opt-in, and that includes a model ID that Claude Code doesn't recognize.

**2. Which version is installed?** That default set holds for Claude Code v2.1.268 and later. The TypeScript Agent SDK bundles it from v0.3.268.

**3. Is `CLAUDE_CODE_ENABLE_TASKS=0` set?** Where task tracking is available, Claude Code supplies the four Task tools. Setting this variable to `0` supplies `TodoWrite` in their place.

The two options differ in what a call carries. `TodoWrite` creates and manages a structured task list, and its input is a `todos` array. Every item needs all three fields, and `status` is `"pending"`, `"in_progress"` or `"completed"`:

```typescript
// TodoWriteInput
const list = {
  todos: [
    { content: "Run tests", status: "in_progress", activeForm: "Running tests" },
    { content: "Update changelog", status: "pending", activeForm: "Updating changelog" },
  ],
};
```

`TaskCreate` handles a single task per call and returns the ID assigned to it. Only `subject` and `description` are required, while `activeForm` and a `metadata` record are optional:

```typescript
// TaskCreateInput
const task = {
  subject: "Run tests",
  description: "Run the unit tests and report failures",
};
```

Keep the default when your code follows individual tasks by ID. Set the variable when your code is written to read a `todos` array.